Sensitive work should go in a private channel, which means a person delegating to Claude needs to consider the channel's visibility before posting. A second habit applies at the same stage: framing the job around its outcome instead of a list of steps, as one would for someone with complete knowledge of the workspace. Both habits belong to "pick the work," the step that comes before writing a request for Claude Tag.